**Inherited a `.claude/hillclimb/` folder from a coworker who was tuning our Claude app. What am I looking at?**

That folder is the default working directory of an eval hill-climbing loop (`/claude-api hillclimb`), which runs a fixed eval, changes the app and reruns it. Four kinds of data have fixed shapes:

- `_state.json`, at the flow root, holds loop state and report config.
- `results.jsonl`, in `baseline/`, `v1/`, `v2/` and so on, has one row per case per rep (a repeated run of a case).
- `summary.json` is a per-variant header whose fields are all optional.
- `traces/<id>_rep<k>.json` is the verbatim transcript of one rep of one case.

The report generator reads this tree directly, so file and field names are an exact contract.